Rafael, an IT administrator at a mid-sized law firm, pushed the Claude add-in to every mailbox from the Microsoft 365 Admin Center and marked the rollout done. Now associates have the Claude button in Outlook, but inbox triage and search do not work.

One step is missing. Claude for Outlook reads mail and calendar data through Microsoft Graph, and that requires a consent grant that is separate from the Integrated apps deployment he completed. Deploying the add-in does not provide it.

The grant is given once and covers the whole tenant, meaning the firm's entire Microsoft 365 organization. Two roles can give it: a Global Administrator or a Cloud Application Administrator. If Rafael holds neither role, he asks someone who does to open the admin consent link in a browser where they are signed in to the firm's tenant and select Accept.